Social posts staged in HubSpot are tied to a campaign by a UUID, so Claude needs that ID before creating them. It arrives in the response to campaign creation, shaped like this:

```
{ "id": "<campaign_id>", ... }
```

The request that produces it carries a `name`, a `startDate`, an `endDate`, a `currencyCode` drawn from the Business context block (AUD, for example), and a `utm` object holding `source`, `medium` and `campaign`. According to the HubSpot staging reference of the canva-creator skill, in Anthropic's small-business plugin, the endpoint is `POST /marketing/v3/campaigns`.